**I'm drawing up our architecture. In Claude Managed Agents, which tools execute on our machines and which on Anthropic's?**

That depends on the kind of tool. Claude Managed Agents (beta) splits execution in two.

Custom tools, declared on the agent as `{"type": "custom", ...}`, stay with you. The function runs in your own process when an `agent.custom_tool_use` event arrives.

Built-in tools, switched on with `{"type": "agent_toolset_20260401"}`, run inside the session sandbox and act on `/workspace`.

The second half is what changes for a team coming from the Claude Agent SDK, where those same built-in tools run in your process and work against your filesystem. After migrating, local files that the agent reads have to be uploaded or mounted as session resources.